**Briefing: the ADLC plugin in the Claude marketplace**

ADLC is a plugin with a listing in the Claude marketplace on claude.com, at https://claude.com/marketplace/plugins/adlc. The short name stands for Agentforce Agent Development Life Cycle. Its four letters match the last four words of that phrase (Agent, Development, Life, Cycle), and the word Agentforce comes in front of them in the full name.

The listing describes the plugin in a single line: "Agentforce Agent Development Life Cycle — author, discover, scaffold, deploy, test, and optimize .agent files". That line names one kind of object and six activities performed on it.

- **Object:** .agent files, meaning files that carry the `.agent` extension.
- **Activities, in the order listed:** author, discover, scaffold, deploy, test, optimize.

All six verbs share the same object. The plugin is therefore presented as covering the authoring of .agent files, their discovery, their scaffolding, their deployment, their testing and their optimization, with "life cycle" as the term in the name that groups these together.

The marketplace page for ADLC also displays an install count, which stood at 554 when the page was recorded.